An online wine shop stores each of its agent's bulk tasting-note jobs in a database table with two required text columns, title and summary. Some inserts fail on the summary. The shop uses dynamic workflows in Claude Managed Agents (beta), where each bulk job is a workflow run introduced by the `workflow_run.created` event. The two text fields on that event behave differently. The `name` is either written by the model or assigned by the server. The `description` is `null` whenever the workflow gives none, and those are the rows that fail.

The fix is to make the summary column nullable, or to substitute a value in the Python handler:

```python
def run_labels(event: dict):
    title = event["name"]
    summary = event["description"] or ""
    return title, summary
```

To identify a run across its events, the shop keys the row on `workflow_run_id`, which starts with `wrun_`, and treats `name` as display text.